A `tool_removal` block takes a tool out of service in a running Claude API conversation while its definition remains in the `tools` array. The definition stays because deleting it would change the tool set and break preserved thinking, which requires the context before replayed `thinking` blocks to be unchanged. If the model calls the tool anyway, the harness answers with an ordinary "not available" error. A model that doesn't accept mid-conversation `role: "system"` messages, such as Claude Sonnet 5, doesn't accept `tool_removal`.